The `multiagent` argument of `client.beta.agents.create(...)` in the Python SDK can describe a Claude Managed Agents (beta) agent that takes advice but never delegates. Below, an agent on `claude-sonnet-5-6` gets Claude Opus 5.6 as its advisor, the model its primary thread consults mid-turn. Because `subagents` and `workflows` are on by default, each must be disabled explicitly.

```python
agent = client.beta.agents.create(
    name="Migration writer",
    model="claude-sonnet-5-6",
    system="You write database migrations.",
    multiagent={
        "type": "multiagent_20261001",
        "advisor": {"type": "enabled", "model": "claude-opus-5-6"},
        "subagents": {"type": "disabled"},
        "workflows": {"type": "disabled"},
    },
)
```